**`artifact_id` in Download Code Artifact Version Content**

`artifact_id` is the first path parameter of the Compliance API endpoint Download Code Artifact Version Content, `GET /v1/compliance/apps/code/artifacts/{artifact_id}/versions/{version_id}`. It is a string that holds the Artifact ID, which is a tagged ID such as `cart_abc123`. The value selects the Artifact whose version is downloaded. It also appears in the file name of the `Content-Disposition` response header, which is `{artifact_id}-{version_id}.zip` for a ZIP archive and `{artifact_id}-{version_id}.txt` otherwise.